**Why the FastMCP import fails, and what to install**

A Python project that builds a Model Context Protocol (MCP) server may stop at its import line:

```python
from mcp.server.fastmcp import FastMCP
```

Check which version of the MCP Python SDK is installed. The line works on version 1 and fails on version 2, because version 2 renamed `FastMCP` to `MCPServer`. To keep code written around `FastMCP` running in a project that you set up yourself, install version 1 by giving `"mcp[cli]<2"` as the package specifier.